Whether an organization's administrators may change or delete an RBAC (role-based access control) Role depends on its kind, as the Anthropic Terraform provider's documentation describes it. Roles that administrators can change and delete are marked `custom`. Roles that Anthropic provisions, and that administrators can neither change nor delete, are marked `built_in`. The `anthropic_rbac_roles` data source reports this distinction in each item's `source` attribute.